An operations analyst at an events company keeps calendar reminders for when temporary uploads to the Claude API will run out. He works out each date by hand from the upload time, and he has no record at all for older files.

The `expires_at` field makes the arithmetic unnecessary. It is part of the FileMetadata object, the per-file record that the Claude API's List Files endpoint (`GET /v1/files`) returns. The value is an RFC 3339 datetime string marking when the file will expire and become unavailable for download. For a file uploaded with `expires_in_seconds`, it equals the upload time plus that value. A null value means that the file does not expire.

```json
{
  "created_at": "2025-04-15T18:37:24.100435Z",
  "expires_at": "2025-05-15T18:37:24.100435Z"
}
```

This excerpt shows a file created on April 15, 2025 that expires on May 15. The field is optional, so his script should also handle its absence.